You may have run an older setup file for Enterprise Frontier Safeguards (beta) customer-owned storage on Amazon S3, one that gave the IAM roles fixed names such as `anthropic-efs-ingest`. If that setup passed **Test setup** in the Claude Console, leave it alone and don't apply a seven-role file in its Terraform folder. For guidance on having run the earlier file, look in the customer-owned storage troubleshooting page under "Test setup says that Anthropic could not assume the verify role".